"It's all AWS, so one model name should do," says the engineer setting up a wildfire-camera alert summarizer. Her settings file has a single entry labeled AWS, yet her company uses more than one Amazon-hosted route to Claude Opus 4.8.

That single entry has to become three, because each route identifies Claude Opus 4.8 differently:

| Platform | Model ID |
| --- | --- |
| Amazon Bedrock | `anthropic.claude-opus-4-8` |
| Amazon Bedrock (bedrock-runtime) | `global.anthropic.claude-opus-4-8` |
| Claude Platform on AWS | `claude-opus-4-8` |

Amazon Bedrock alone accounts for two of the IDs. The bedrock-runtime form adds `global.` in front of the `anthropic.` prefix. Claude Platform on AWS carries neither prefix and takes the same bare ID as the Claude API. She keys the setting on the exact platform name and not on the cloud vendor.